**Letting the team fix a status report before it goes out**

Before a project lead sends a weekly status onward, the people who did the work can check it and fix what is wrong. Claude Tag, which places Claude in a team's channel as @Claude, supports this by posting its scheduled status digest in that channel in draft form. Corrections are not limited to the lead: any team member can make one by replying. The lead forwards the post after that.